**Who stops `file:///` addresses: the SDK, the network, or me?**

You do. The beta browser toolset in the Python and TypeScript SDKs doesn't check a URL's scheme, so your driver (the code operating the browser) must refuse every scheme you don't intend it to open. That includes `file:`, `javascript:`, `view-source:`, and `data:`.

Two of them show what's at stake. A `file:` URL lets Claude read files on the browser host. A `javascript:` URL runs script in the current page, even when `javascript_exec` is off. Egress rules, the network restrictions on the browser's container, stop neither one.

Most drivers need only `http` and `https`, so allowing just those is the simple route. Anthropic's example URL policy does that and adds `about:blank`, though it isn't production grade.